Rating resumes from 1 to 10 for her dog grooming salon, Ingrid can't explain why one applicant got a 6 and another a 7. She wants a scale she can apply consistently.

The hiring-screener skill in Anthropic's Small Business plugin scores each criterion on four points, on the grounds that more granularity is false precision from a one-page document.

| Score | Meaning |
|---|---|
| 3 | Clear evidence, at or above what the role needs |
| 2 | Evidence of something close or adjacent |
| 1 | Little evidence, but not contradicted |
| 0 | Absent, or evidence points the other way |

A separate dash marks a criterion that cannot be assessed from what was submitted, and it is not a zero. On Ingrid's criterion of salon grooming experience, a resume clearly showing what the role needs earns a 3, while closely related animal-handling work would fit a 2.